An agent in Claude Managed Agents (beta) uses `latest` for an attached skill unless its entry in the `skills` array says otherwise. Holding a skill at one specific version, whether it is a custom skill or a pre-built Anthropic skill, is the job of the optional `version` field. The Python entry below leaves that field out, so the Excel skill defaults to `latest`:

```python
{
    "type": "anthropic",
    "skill_id": "xlsx",
}
```